**Stating both action and output when describing a tool to Claude**

An action followed by a return value is the pattern of the text that explains each tool to Claude in the Claude Cookbook's Python customer service agent, published April 3, 2024 for the Claude API. The cancellation tool reads "Cancels an order based on the provided order ID. Returns a confirmation message if the cancellation is successful." The customer lookup tool reads "Retrieves customer information based on their customer ID. Returns the customer's name, email, and phone number." In both cases the text is the value of the tool dictionary's `description` key.